**`agent.message` and `session.error`: print, then read on (Python)**

`agent.message` carries the agent's content blocks and `session.error` carries an error, and neither marks the end of a turn in a Claude Managed Agents session with async tools. The Python reference client prints the `text` blocks of the first and `event.error.message` of the second, then takes the next event. The scripts through which the agent calls its tools can stay open after an error. Early stops, a refusal for example, appear in `stop_details.type` on the idle event.

```python
if event.type == "agent.message":
    for block in event.content:
        if block.type == "text":
            print(block.text)
elif event.type == "session.error":
    print(f"Session error: {event.error.message}")
```